Mei maintains a service that sends Claude requests for many client firms from a single backend. Her workaround for marking whose request is whose has been to paste the client's name into the top of each prompt, which clutters the prompt text.

User profiles in the Claude API, documented in its beta reference, give her a header for this. A user profile is the record of an entity that a platform serves, such as a company it resells Claude access to. Each profile has an `id`, and sending that value in the `anthropic-user-profile-id` header attributes the request to that entity:

```
anthropic-user-profile-id: uprof_011CZkZCu8hGbp5mYRQgUmz9
```

Three kinds of request can carry the header: Messages requests, Message Batches requests and token counting requests. Mei can tag her live calls, her batch jobs and her token counts in the same way.